**Which field holds a tunnel's domain, name or Workspace?**

A value like `a1b2c3d4.tunnel.anthropic.com` in an Anthropic Admin API tunnel listing is found in the `domain` field, and a name like `Production` is found in `display_name`. The identifier `tnl_01Hx9Kp2RtQvMn3sWbYdLcF8` is the `id`, the string `"tunnel"` is the `type`, a `wrkspc_`-prefixed ID fills `workspace_id`, and timestamps fill `created_at` and `archived_at`. These fields come from the example response of List Tunnels, `GET /v1/organizations/tunnels`, which lists MCP tunnels. That beta endpoint is deprecated in favor of the Claude API's `/v1/tunnels` and is due for removal after its migration window.